# Anatomy of a streamed web search turn

Claude's web search tool gives a model access to current web content and returns answers with citations. In the Messages API (`/v1/messages`), a developer switches it on by adding a `web_search` tool to the request's `tools`. That same tool entry carries the search settings, including `max_uses`, domain lists and `user_location`.

When such a request also enables streaming, the search activity arrives in the stream along with the text. The excerpt below shows the three events that describe one search:

```sse
event: content_block_start
data: {"type": "content_block_start", "index": 1, "content_block": {"type": "server_tool_use", "id": "srvtoolu_xyz789", "name": "web_search"}}

event: content_block_delta
data: {"type": "content_block_delta", "index": 1, "delta": {"type": "input_json_delta", "partial_json": "{\"query\":\"latest quantum computing breakthroughs 2025\"}"}}

event: content_block_start
data: {"type": "content_block_start", "index": 2, "content_block": {"type": "web_search_tool_result", "tool_use_id": "srvtoolu_xyz789", "content": [{"type": "web_search_result", "title": "Quantum Computing Breakthroughs in 2025", "url": "https://example.com"}]}}
```

The first event opens a `server_tool_use` block, which records a call to a tool that Anthropic runs. It has an `id` and the name `web_search`, but no query yet.

The query comes second, inside a `content_block_delta` event. Its delta has the type `input_json_delta`, and the JSON text of the query sits in `partial_json`.

Between the second and third events the stream pauses, because the search is running during that interval.

The third event is another `content_block_start`, this time for a `web_search_tool_result` block that holds the results. Its `tool_use_id`, `srvtoolu_xyz789`, equals the `id` of the earlier `server_tool_use` block, which lets a client pair results with the query that produced them. Claude's response, with its citations, follows the results.